**A bad fix for repeated streaming text**

Seeing output twice, a developer might discard the repeated deltas altogether. That goes too far, because the block has to be assembled from all of the deltas. The right fix is narrower: leave a delta out of the display when it is marked as a replay and its output is already on screen, while still adding it to the block. In Claude's Resumable Messages beta, the marker to test for is `replayed: true`.